"How to control costs and show ROI for Claude Code on Google Cloud", an on-demand webinar on claude.com, presents best practices for controlling AI costs. Spend caps are one of these practices, and they are set at three levels: by user, by team and by organization. Another is model access rules, which are enforced centrally.